**Telling a clean sign-in from one whose credentials weren't saved**

A claude.ai sign-in from a Claude Code terminal session can finish while Claude Code fails to write the new credentials to its credential storage. Starting with v2.1.288, that outcome has its own `Notification` hook matcher, `auth_storage_failure`, which replaces the usual success notification. Ordinary completed authentication is reported under `auth_success`. A hook (a shell command Claude Code runs on an event) that matches only `auth_success` will therefore stay silent when the storage problem occurs.